# Troubleshooting: "We have ZDR, but I'm not sure it covers what I'm doing"

**Symptom.** Your company has a zero data retention (ZDR) agreement with Anthropic, and you cannot tell whether your own use of Claude Platform or Claude Code falls under it.

**Check the account setting.** On Claude Platform, go to Settings > Privacy Controls > Data retention period. That location lets a Claude Platform user confirm whether ZDR is applied to the account.

**Possible cause: you are working in a different organization.** Anthropic reviews and applies ZDR requests on a per-organization basis. A company with two organizations may have ZDR applied to one while you work in the other. The fix is to tell Anthropic's Sales Team about all of the company's organizations.

**Possible cause: Claude Code is running under a consumer account.** Claude Free, Pro and Max are consumer products, and ZDR does not apply to them or to Claude Code used from accounts on those plans. The agreements concern certain commercial products, among them the Anthropic Messages API and Claude Code on Enterprise plans. A developer who runs Claude Code from a personal Max account is therefore outside the employer's agreement.

**Bringing Claude Code under the agreement.** Two routes are covered. One is to access Claude Code via the API with the company's Commercial organization API key. The other is to use Claude Code on an Enterprise plan. Work out which account or key your Claude Code is using, and compare it with those two routes.